# Questions and answers: what Amazon Bedrock gives Praxis AI

Praxis AI runs its professor digital twins, which are virtual teaching assistants for higher education, on Claude through Amazon Bedrock. These answers follow Anthropic's case study on Praxis and its CEO, David James Clarke IV.

**What did Praxis gain by running Claude inside its AWS infrastructure?**
Clarke listed four benefits: better middleware performance, faster scaling of the business, enhanced security and decreased costs. The case study says the growth was possible because every key service sat within one AWS cloud instance.

**How is data protected?**
Bedrock enables Praxis to secure user privacy and institutional intellectual property (IP) in secure instance "vaults." The controls include secure API authentication, SSO (single sign-on) authorization and protected data processing. Clarke said: "All our student identity information is anonymized, and all institutional IP, including the content we use for retrieval-augmented generation, is protected."

**How does pricing work for Praxis?**
Bedrock's pricing is pay-as-you-go. According to the case study, this optimizes token costs as usage grows and reduces the overhead of managing infrastructure.

**What did engineers do with the freed effort?**
Clarke said the agility let the Praxis engineering team focus on application-level innovation. Its releases included multi-agent workflows, real-time conversational voice, proactive trigger APIs and data insight dashboards.

**What happens when a new Claude model launches?**
Praxis can move to it in Bedrock with zero downtime, Clarke said. He values day-one access because, in education, AI improvements bear directly on how students do.